Coupler.io, according to its listing in the Claude marketplace, fetches raw data and transforms it into what the listing calls "actionable intelligence." Google Ads, Facebook, HubSpot and Salesforce are named as examples of the platforms that the data comes from. The stated aim of the plugin is smarter, faster decision-making based on business information that is accurate and up to date.